**I assumed Claude only handles the numbers. Do I have to style the dashboard myself afterward?**

You don't, because the visual style can be part of your request. When you ask Claude for a spreadsheet dashboard, describe how it should look along with what it should contain. One example is asking for a "quiet luxury" editorial aesthetic and spelling out what that means: muted sage green as the accent color, plenty of whitespace, and restrained typography. A brief like that addresses the overall mood, the color, the spacing and the type in a single sentence. To check the outcome, download the spreadsheet and open it, as formatting and typography don't show in Claude's chat preview.